An on-call engineer at a furniture retailer sees failed requests in the logs of the company's chat bot. She needs to know whether they were turned away as unverified or whether something else broke. Her bot follows the Zoom Team Chat chatbot example from the Zoom plugin in `anthropics/knowledge-work-plugins`, and its webhook handler in `routes/webhook.js` separates the two cases by status code.

```javascript
} catch (error) {
  console.error('Webhook error:', error);

  if (error.message.includes('signature')) {
    return res.status(401).json({ error: 'Invalid webhook signature' });
  }

  return res.status(500).json({ error: error.message });
}
```

A caught error whose message contains "signature" returns HTTP 401. Both errors from the example's signature check qualify: "Missing signature headers" and "Invalid webhook signature". Any other caught error returns HTTP 500 with its own message. For "Invalid signature", the guide's troubleshooting table says to verify that `ZOOM_VERIFICATION_TOKEN` matches Zoom Marketplace.